Data arriving on a Zoom WebSocket has to be turned into an object before an application can act on it. The Zoom plugin's `connection.md` guide in anthropics/knowledge-work-plugins does this in the `message` listener of its `ReconnectingWebSocket` class, which runs `JSON.parse` on the data and forwards the result. The destination is an overridable method that reads `event.event` and `event.payload`, named `handleMessage(event)`.

```javascript
this.ws.on('message', (data) => {
  this.handleMessage(JSON.parse(data));
});
```